**`/teleport` and `/web-setup` when the cloud-session policy can't load**

`/teleport` and `/web-setup` are Claude Code commands that need cloud sessions. Submitted inside a session when the organization's policy couldn't be loaded, they give the `Couldn't verify` message, even for failures where your shell would print a `Cloud sessions aren't available:` form. The second sentence differs from the shell version:

```text
Couldn't verify your organization's policy for cloud sessions. Check your network connection, then restart Claude Code and try again.
```